**`status` and `is_error` on a `tool_result` (Claude Messages API)**

`status` and `is_error` are both optional fields of a `tool_result` block, and they cannot be sent together. `status` names the state of the tool call after the result, while `is_error` is a boolean. When `status` is absent, `is_error` decides the outcome: the call ends as `failed` if `is_error` is true, and as `completed` otherwise. The following block has no `status`, so its call ends as `failed`:

```json
{"type": "tool_result", "tool_use_id": "toolu_05", "content": "Timed out", "is_error": true}
```